**Keeping client and server histories aligned after compaction**

Once the Claude API has summarized a conversation through server-side compaction (beta), client and server need the same view of the history for a rolling screenshot buffer to keep working correctly. Anthropic's recommendation of May 13, 2026 is to drop everything before the compaction marker from the local messages array, before the next turn, whenever the response reports a compaction. With `context_mgmt` holding the response's `context_management` field, the core steps are:

```python
compaction = next(
    (e for e in context_mgmt["applied_edits"] if e["type"] == "compact"),
    None,
)
if compaction is None:
    return messages

keep_from = compaction["message_index_after_compaction"]
return messages[keep_from:]
```

These lines come from Anthropic's example function `truncate_to_last_compaction`.